# Pull Request Review: "Shorten the Claude Prompt to Speed Up Ticket Tagging"

**Change under review.** The author rewrote the prompt that a support tool sends to Claude to tag incoming tickets. The description reads: "Responses feel slow and the bill is high, so I trimmed the instructions. Output looks fine to me."

**Comment 1: "Looks fine" is not a success criterion.** Prompt engineering for Claude, meaning the revision of a prompt to get better results, presumes that three things already exist: success criteria that are clearly defined for the use case, ways to test against them empirically, and a first draft prompt to improve. This branch has only the draft. Nothing states what a correctly tagged ticket is, and no test compares the old prompt with the new one.

**Comment 2: Build the missing pieces before editing further.** When any of the three is absent, the time goes into establishing it first. Anthropic's guide "Define success criteria and build evaluations" has tips for this step. An evaluation, or eval, is a test of outputs against the criteria.

**Comment 3: The prompt may be the wrong thing to change.** The two complaints here are latency and cost. Both can sometimes be improved more easily by choosing a different model than by reworking a prompt. Anthropic's prompt engineering guidance concentrates on criteria that a prompt can control, and some criteria and failing evals are better solved another way.

**Requested changes**

1. Write down the success criteria for ticket tagging, including the latency and cost targets.
2. Add an empirical test for them.
3. Run that test on the trimmed prompt, and also on the original prompt with a different model, then attach both results.